**When one team's bulk job shares limits with everyone**

At a used-car marketplace, the listings team runs heavy description-writing jobs on the Claude API, and the support team runs a live chat helper. All of it sits in the one space their organization came with. The teams coordinate through a shared calendar marked "big job tonight."

**Workspaces** give each team its own boundary. Every Claude Console organization, the kind used for building with the Claude API, has a default workspace, and more can be added, such as one for each team or environment. A workspace that is added can have its own members, its own spend limits and its own rate limits.

The marketplace adds a listings workspace and a support workspace, assigns each team's members to the matching one, and gives each its own spend and rate limits. Every request to Claude then runs in one workspace.